Three calls are enough for the Zoom plugin's Kotlin sample to present a Zoom Contact Center scheduled callback on Android. First comes `ZoomCCInterface.getZoomCCScheduledCallbackService()`. Next is `init`, given `ZoomCCItem(apiKey = callbackApiKey, sdkType = ZoomCCIInterfaceType.SCHEDULED_CALLBACK, serverType = CCServerType.CCServerWWW)`. Last is `service.fetchUI()`. Neither a listener nor `login()` is part of the sequence. In the Contact Center skill of the plugin, hosted in anthropics/knowledge-work-plugins, this sample carries the heading "Scheduled Callback Pattern".